`omitClaudeMd` is a field in a custom Claude Code subagent's definition. Without it, the subagent loads `CLAUDE.md` the same way the main conversation does; setting it turns that loading off. If a subagent with this field ignores `CLAUDE.md` instructions, remove the field. For any other custom subagent that misses instructions, put the critical ones in the body of the agent file, which becomes the agent's system prompt.